**Which credential fits when Claude Desktop connects to Claude Platform on AWS**

The situation decides how Claude Desktop on 3P should authenticate to Claude Platform on AWS. If people should sign in individually and have no AWS tools installed, supply IAM Identity Center details and use AWS sign-in. If developers already work with the AWS CLI, put a named profile on each device, which is the AWS profile method. If a key may not live in the configuration, a helper script on every device prints it. For a trial, where one shared long-lived key is acceptable although requests can't be traced to specific people, use an API key.